**Two settings that can vanish together at session creation**

Default effort and a missing geography pin in the same Claude Managed Agents session can have a single cause. When a session is created with its own model configuration, that configuration replaces the agent's object completely. Without an `effort` key, the session uses the model's default effort level. Without an `inference_geo` key, the agent's pin on the geography serving model requests is cleared for that session. The mechanism responsible is the per-session `model` override.